An org admin's change to a plugin's installation preference can be made at the organization level or as an override for a group. To tell the two apart in Anthropic's Compliance API (`GET /v1/compliance/activities`), check the `plugin_installation_preference_updated` activity for a tagged group ID. A null there marks an org-level change, and a value marks a group-level override. The ID is held in `group_id`, with the group's name in `group_name`.